`managedMcpServers` is the Claude Desktop on third-party (3P) configuration key whose entries standard Claude Desktop mostly leaves unloaded. On a device where the migration to Claude Enterprise isn't turned on, standard Claude Desktop (the mode where users sign in to claude.ai) loads just one thing from those entries: a built-in Microsoft 365 connector set in the device's managed profile. It also doesn't load the connectors, plugins, or extensions that users added outside **Code** in 3P mode.